**Reading sales data without being misled: the content-strategy skill's analytical warnings**

Anthropic's Small Business plugin, published in the anthropics/knowledge-work-plugins GitHub repository, includes a content-strategy skill with a reference file of "gotchas," or common pitfalls. It lists seven: confusing correlation with causation, ignoring low-velocity high-margin products, seasonal benchmarks that don't fit the niche, missing the composite picture of "what's selling," not accounting for inventory constraints, a QuickBooks profile that isn't set up before first use, and PayPal rate-limiting on repeated calls. Three of them concern how sales figures are interpreted.

*Cause.* A product that peaked in March did not necessarily peak because of March marketing; the cause might be seasonal demand. The skill warns that pushing hard on a slow-moving product because it sold well once wastes creative energy. Claude is told to check whether the peak is seasonal or a one-off spike. A seasonal peak calls for positioning the product for March of the next year, and a one-off spike should not be over-indexed on.

*Calendar.* "Retail peaks in November" holds for many businesses but not all. In the skill's examples, a tax prep service peaks in March and pool companies peak May–August, so Q4 benchmarks don't apply. Because generic benchmarks steer a plan wrong, Claude is told always to ask the user, "Does this seasonality match your reality?"

*Metric.* "What's selling" can mean revenue, margin, velocity, customer lifetime value or retention, and different metrics tell different stories. The wrong choice favors products that look good once but bring no repeat customers. Rather than treating "top seller" as highest revenue, Claude is to ask how the owner measures success and rank by that metric, or combine multiple metrics for balance.